Three people at a small publishing house want AI help: an editor who wants to talk through ideas for a book jacket, an operations lead who wants to hand off a stack of paperwork, and a developer who maintains the online shop. Austin Lau of Anthropic offered a framework for this choice in a June 3, 2026 article. Chat suits the editor: the user uploads a file, pastes text or describes what's going on and gets an answer, and Lau says it is for answers, brainstorming and thinking out loud. Claude Cowork, in the Claude desktop app, suits the operations lead, because there the user is delegating work to Claude. Claude Code suits the developer, since it is made for building and shipping software. Lau's advice: "If your work lives in code, start there."